**`prompt` and `claude_args` inputs of the Claude Code GitHub Action**

`prompt` and `claude_args` are optional inputs of the Claude Code GitHub Action. Like the action's other inputs, each is a key under `with:` in the `anthropics/claude-code-action` step. `prompt` holds Claude's instructions, as plain text or as a skill invocation. Without it, Claude responds to the trigger phrase, which is `@claude` by default. `claude_args` carries CLI arguments through to Claude Code.

```yaml
- uses: anthropics/claude-code-action@v1
  with:
    anthropic_api_key: ${{ secrets.ANTHROPIC_API_KEY }}
    prompt: "Generate a summary of yesterday's commits and open issues in ${{ github.repository }}"
    claude_args: "--max-turns 5"
```